`subscribe(userId, RAW_DATA_TYPE_VIDEO)` attaches the renderer to one user's video stream in the Zoom plugin's raw video capture guide for the Windows Meeting SDK. It is called on `videoHelper`, the object filled in by `createRenderer()`, and its result is compared with `SDKERR_SUCCESS`. Once the subscription succeeds, frames arrive asynchronously in the delegate's `onRawDataFrameReceived()` callback.

```cpp
err = videoHelper->subscribe(userId, RAW_DATA_TYPE_VIDEO);
if (err != SDKERR_SUCCESS) {
    std::cerr << "[VIDEO] Subscribe failed: " << err << std::endl;
    return;
}
```